**Following one scheduled run on Claude Platform on AWS**

Consider a Claude Managed Agents agent with an hourly scheduled deployment, meaning a cron schedule that starts sessions without human action. Scheduled deployments are in beta on Claude Platform on AWS, and also on the Claude API and Claude Models on Google Cloud (Anthropic managed). This account follows the AWS case.

*The fire time arrives.* Execution is not pinned to the second. Load is distributed with jitter of up to 15 percent of the interval between runs, bounded at 5 seconds on the low end and 9 minutes on the high end. For an hourly schedule, 15 percent is exactly 9 minutes.

*The session needs an identity.* On AWS, a run creates its session as an IAM role in your own account, the one named in the agent's `execution_identity` when the agent was created. Two separate pieces of IAM configuration support this:

- The role's **trust policy** governs who may use the role. It has to allow `sts:AssumeRole` and `sts:SetSourceIdentity` for the service principal `aws-external-anthropic.amazonaws.com`.
- The role's **permissions** govern what the role may do. They have to allow three actions: `aws-external-anthropic:CreateSession`, `sts:GetWebIdentityToken` and `sts:TagGetWebIdentityToken`.

*The agent works.* The deployment's initial event, a `user.message` or a `user.define_outcome`, starts the task.

*The record remains.* A session is a stateful resource, so its transcript persists until you delete it. Scheduled deployments are not eligible for zero data retention (ZDR), apart from self-hosted Managed Agents under Legacy ZDR.